Neither a mirror nor an off switch exists for the model catalog download once an organization manages Claude Desktop 3P from the Enterprise Admin Console, which can't hold `modelCatalogEnabled` or `modelCatalogUrl`. Newer apps get the catalog from Anthropic, while older console-managed apps don't request it at all. The dividing line is Claude Desktop 20.10192.0, the first version in which such an app fetches it.